**How to get a Google identity token on Cloud Run for Claude API federation**

These steps prepare a Cloud Run service for Workload Identity Federation (WIF), in which the service exchanges a Google-signed identity token for a short-lived Claude API access token.

**1. Check the prerequisites.** The workload needs a user-managed Google service account. The Compute Engine default service account does not meet this requirement. On the Anthropic side, you need permission in the Claude Console to create service accounts, federation issuers, and federation rules for your organization.

**2. Attach a dedicated service account at deploy time.**

```bash
gcloud run deploy my-service \
  --service-account inference-worker@my-project.iam.gserviceaccount.com
```

The attachment is all Google asks for. Identity tokens are issued automatically to any workload that has a service account attached, and there is no further feature to switch on. Cloud Functions, App Engine, and Compute Engine follow the same principle: attach a dedicated service account to the service or instance.

**3. Request the token from inside the workload.** The metadata server signs a token on demand:

```text
GET http://metadata.google.internal/computeMetadata/v1/instance/service-accounts/default/identity?audience=https://api.anthropic.com&format=full
Metadata-Flavor: Google
```

Send the `Metadata-Flavor: Google` header along with the request.

**4. Verify the two query parameters.** Set `audience` to the value you plan to register with Anthropic, here `https://api.anthropic.com`. Keep `format=full` in the URL, because that parameter is what puts the `email` claim, the readable service account address, into the returned token.